# Troubleshooting: no telemetry from Claude Desktop on 3P reaches the collector

**Symptom.** `otlpEndpoint`, the key that points Claude Desktop on third-party (3P) at your OpenTelemetry collector, is set. Users chat normally and report no errors, yet the collector receives nothing.

**Why the app is quiet.** When the collector refuses requests or can't be reached, Claude Desktop keeps working and drops the affected telemetry batches. It displays no error for this. The one exception is a user who sends a rating of a reply: the rating fails, so that user sees an error. Diagnose from the collector's side by sending a message in the app and reading the collector's own request logs.

**Check 1: was the app restarted?** Both `otlpEndpoint` and `otlpHeaders` are read at launch. An app that was already running when you changed either key hasn't read the new value, so have the user restart it and send another message.

**Check 2: does the perimeter firewall allow the collector's host?** The host has to be allowed there. Adding it to `allowedEgressHosts` is not the fix, because the export isn't checked against the agent egress allowlist and `otlpEndpoint` needs no entry in that key.

**Check 3: does the device trust the certificate?** With an `https://` endpoint, every device opens its own connection to the collector. The collector therefore has to present a TLS certificate that the device's operating system trusts. Find out as well whether a TLS-intercepting proxy sits between the devices and the collector.

After each fix, repeat the test message and look for new requests in the collector's logs.